Ines runs platform tooling at a logistics firm and is scripting how her CI jobs get access to the Claude API. Her script sends an Admin API key, and the call to set up the access rule never goes through.

The endpoint she is calling is Create Federation Rule, `POST /v1/organizations/federation_rules`. It creates a federation rule owned by her organization, which is a rule that binds an external OIDC identity to Anthropic. Admin API keys are not accepted there. The call requires an OAuth access token carrying the `org:admin` scope, and that token has two possible origins: the `ant` login command, or a workload identity federation rule. Ines logs in with the scope:

```bash
ant auth login --scope org:admin
```

She then replaces the Admin API key in her script with the resulting OAuth token, sent in the `Authorization: Bearer` header.